The `svac_` prefix marks the ID of a service account, which is an identity on Claude Platform that doesn't belong to a human. Two kinds of credential act as a service account: service account keys and Workload Identity Federation tokens. The Admin API endpoints that create and manage service accounts accept only an access token with the `org:admin` scope, so a Console Admin API key won't work for them. These endpoints don't apply to Claude Enterprise organizations.